**Does the faster model still read pictures?**

A museum's digital team is building a tool that looks at photographs of objects, drafts label text and helps with small scripts for the website. Tomás, who leads it, has been keeping a spreadsheet to work out which Claude model can handle photos, which can write and which can program. He fears that a cheaper choice will drop one of those skills.

The spreadsheet is unnecessary. Claude Opus, Claude Sonnet and Claude Haiku all share Claude's core capabilities, including text generation, coding and image analysis. Each of the three families can take on the photos, the labels and the scripts.

What separates them is the balance of intelligence, speed and cost. Tomás should choose on that basis: Opus when the task needs the strongest reasoning, Haiku when responses must be as fast as possible, and Sonnet for a balance.